A desktop support team has been emailing staff instructions for closing a warning about old servers, and the tickets come back whenever the warning reappears. They run Claude Desktop on third-party (3P) and would rather handle it centrally.

On 3P, an administrator can hide the notice "Claude may stop connecting to some older servers" through configuration. Set `disableConfigDeprecationWarnings` to `true` in the configuration source that the devices use. The setting hides this notice and the app's other deprecation warnings too, but only until their last 24 hours, so users can still see a warning at the end. Servers should still be ready by January 4, 2027, when they need to support more than older encryption methods for the `curl`, `git` and `ssh` commands Claude runs in chats and tasks. Claude for Government differs: its admin portal has no setting that hides the notice.